A home-brewing assistant on the Claude API needs cost estimates for configurations that haven't been run yet. Its developer's shortcut is to compare price lists and guess how many tokens each model will use.

A model × effort cost search projects a cell's cost from billing texture instead, and never from priors alone. Billing texture means the tier's token prices multiplied by a measured token profile, and the profile must come from the candidate's own effort level. A low-effort candidate is projected from the banked profile of a low-effort cell, such as the old model's low-effort run from the round-0 diagnostic. Borrowing the incumbent's profile at a different effort overstates the candidate by roughly the effort ratio. The developer saves token counts from every eval run, labeled by effort, and picks the matching profile for each projection.